# How to swap a workspace key for a personal or service account key on Claude Platform

Workspace keys are the legacy type of Developer API key on Claude Platform. To replace one with a personal key (which acts as you) or a service account key (which acts as a service account), follow four steps in this order.

**1. Decide the key type.** Pick a personal key for a tool that only you run. Pick a service account key for a shared or unattended workload.

**2. Create the new key.** Scope it to the workspace that the old key belonged to. The exception is an integration that needs more than one workspace, which calls for a key scoped to the organization. If you chose a service account key, ask an organization admin to create it.

**3. Deploy the new key.** Put it wherever the integration reads the old one. That is usually the `ANTHROPIC_API_KEY` environment variable or an entry in a secrets manager. The Python SDK picks up the variable automatically:

```python
client = Anthropic()  # reads ANTHROPIC_API_KEY
```

A key scoped to the organization needs one more change, because each Claude API request must name a workspace in the `anthropic-workspace-id` header. The Python client can set it once for all requests:

```python
workspace_client = Anthropic(
    default_headers={"anthropic-workspace-id": "wrkspc_01AbCdEfGhJkLmNpQrStUvWx"},
)
```

**4. Retire the old key.** Open the API keys page in the Claude Console (`platform.claude.com/keys/api-keys`) and disable the workspace key. Check that the integration's requests still succeed. Delete the old key only after that check passes, since deletion is permanent.